**Reusing a Claude Code sign-in setup for Word and PowerPoint**

"We already have a settings file and a helper script, so can't we just ship those to the marketing team?" asks a platform engineer planning a rollout of Claude for Word and PowerPoint without individual Claude accounts.

Environment variables, a settings file and helper scripts are how Claude Code configures authentication. The Claude Office add-ins (Excel, PowerPoint, Word, Outlook) on third-party platforms authenticate according to the connection path that the IT admin selects:

- **LLM gateway:** manual entry in the add-in UI.
- **Amazon Bedrock, keyless Microsoft Foundry, and Entra gateways managed from the Enterprise Admin Console:** Microsoft Entra ID.
- **Google Cloud Vertex AI:** Google OAuth.
- **Microsoft Foundry with a resource key:** an Azure API key.

The engineer's company calls Amazon Bedrock directly, so its marketers authenticate through Microsoft Entra ID.